# Worked Example: A Sales CSV Goes In, a Report Comes Back

A developer wants a Claude Managed Agents agent (beta, TypeScript SDK `@anthropic-ai/sdk`) to read `data.csv` and produce a report. An agent is a stored, reusable configuration, and a session is one run of it in an environment. In the code below, `client`, `agent` and `environment` already exist.

**Step 1: upload.** The Files API stores the CSV and returns an object whose `id` the session will reference.

**Step 2: mount.** A `resources` entry of type `"file"` places the upload at `mount_path`.

```typescript
import fs from "fs";

const file = await client.beta.files.upload({
  file: fs.createReadStream("data.csv"),
});

const session = await client.beta.sessions.create({
  agent: { type: "agent", id: agent.id, version: agent.version },
  environment_id: environment.id,
  async_tools: { type: "enabled" },
  resources: [{ type: "file", file_id: file.id, mount_path: "/data.csv" }],
});
```

**Step 3: let the agent work.** The report should be written to `/mnt/session/outputs/`, because files written there can be listed and downloaded afterwards.

**Step 4: collect.** List the session's files by passing its ID as `scope_id`, then download the ones that are downloadable.

```typescript
const outDir = `session_files/${session.id}`;
fs.mkdirSync(outDir, { recursive: true });

const files = await client.beta.files.list({
  scope_id: session.id,
  betas: ["managed-agents-2026-04-01"],
});
for (const f of files.data) {
  if (!f.downloadable) continue;
  const resp = await client.beta.files.download(f.id);
  fs.writeFileSync(`${outDir}/${f.id}`, Buffer.from(await resp.arrayBuffer()));
}
```

Two lines in the loop deserve attention. The `downloadable` check exists because `files.data` also contains the files you mounted, here the CSV from step 2. The local path ends in `f.id` because `f.filename` is untrusted and must never serve as a path.